Giving a Claude Managed Agents agent the tools of GitHub's MCP server takes two entries in the Go SDK's beta agent parameters. One says where the server is, at `https://api.githubcopilot.com/mcp/`, and labels it. The other adds the server's tools and refers back to that label. The label is `"github"` in both places: `Name` on `anthropic.BetaManagedAgentsURLMCPServerParams` and `MCPServerName` on `anthropic.BetaManagedAgentsMCPToolsetParams`. Credentials appear in neither entry, because they come from a vault attached to the session.

```go
MCPServers: []anthropic.BetaManagedAgentsURLMCPServerParams{{
    Name: "github",
    URL:  "https://api.githubcopilot.com/mcp/",
}},
Tools: []anthropic.BetaAgentNewParamsToolUnion{{
    OfMCPToolset: &anthropic.BetaManagedAgentsMCPToolsetParams{MCPServerName: "github"},
}},
```